To sanity-check numbers before writing any application code, a developer on a sheet-music search tool wants one terminal command listing Claude token counts per model. The beta Usage and Cost Analytics API answers that at `GET /v1/organizations/analytics/usage`.

Calling it with curl takes two additions. Every request must include the header `anthropic-beta: analytics-usage-cost-2026-08-24`. And since parameter names like `group_by[]` and `models[]` contain square brackets, curl needs `--globoff`.

```bash
curl --globoff \
  "https://api.anthropic.com/v1/organizations/analytics/usage?starting_at=2026-09-01T00:00:00Z&ending_at=2026-09-08T00:00:00Z&group_by[]=model" \
  -H "x-api-key: $ANTHROPIC_API_KEY" \
  -H "anthropic-beta: analytics-usage-cost-2026-08-24"
```

Here `ANTHROPIC_API_KEY` holds an Admin API key (`sk-ant-admin...`) for a Console organization. The same two additions apply to `/v1/organizations/analytics/cost` and to each follow-up page. The SDKs and the `ant` CLI send the beta header themselves.